**Is 1,024 itself allowed, or must I go above it?**

*Off-by-one worry. I'm adding a slider for the extended thinking budget in our Claude API tool and need the exact lowest stop. 1,000? 1,024? 1,025?*

Start the slider at 1,024. The minimum is inclusive, so a `budget_tokens` of exactly 1,024 is accepted:

```json
{"thinking": {"type": "enabled", "budget_tokens": 1024}}
```

A round 1,000, or even 1,023, is too small and returns a 400 `invalid_request_error`:

```text
thinking.enabled.budget_tokens: Input should be greater than or equal to 1024
```

Check `max_tokens` at that lowest stop as well. When interleaving isn't in effect, `max_tokens` has to be greater than the budget, so pairing a 1,024 budget with a `max_tokens` of 1,024 fails with a different 400.